**I started two sessions on the same repo in the Claude Desktop Code tab. Each gets its own copy of the code automatically, right?**

No. In the Code tab of Claude Desktop, the **Worktree** option is off by default, and with it off Claude works directly in the project folder itself. Two sessions pointed at the same folder are therefore working on the same files.

To isolate a session, turn on **Worktree** before you start it. The session then runs in its own Git worktree, which is an isolated copy of the project. The option applies to projects that are Git repositories, and the choice is made ahead of the session's start, so set it when you create the new session.